At a whiteboard, a solutions architect named Hana is sketching a customer-support app that uses Claude and draws on two outside services through ready-made tool servers. She has boxes for her backend, for Claude, and for the tool servers, but she is unsure which arrows go where.

The basic architecture of the Model Context Protocol (MCP) settles the drawing. MCP is a communication layer that gives Claude context and tools. Hana's own server is the MCP Client. It connects to MCP Servers, which hold tools, prompts, and resources, and each MCP Server calls an outside service. One client can connect to more than one server, so she draws two. Her server also exchanges messages with Claude. The finished sketch puts her backend in the middle, talking both ways with Claude on one side and with the MCP Servers on the other.